**Q: My editor left a pile of comments and tracked suggestions in our Google Doc. Can Claude work through them and put its own fixes in as suggestions?**

Not directly. In Google Docs, Claude for Google Workspace (in beta) cannot read, reply to, or resolve comments. To have Claude act on a comment, paste its text into the sidebar chat. Claude also cannot accept or reject existing suggestions, so those stay with you.

Claude's own changes land as direct edits, not as suggestions. To review each change first, use "Ask before edits", the default setting of the mode selector at the bottom of the sidebar. In that mode Claude describes what it is about to do and waits for you to click "Allow."